**Regex and BM25: two query styles, one search scope**

The regex and BM25 variants of the Claude API's tool search tool let Claude 4.5 and later models find tools on demand. They part ways on how a search is written: regex (`tool_search_tool_regex_20251119`) takes a Python `re.search()` pattern, and BM25 (`tool_search_tool_bm25_20251119`) takes a natural language query. What they look at is identical, namely four fields:

- tool names
- tool descriptions
- argument names
- argument descriptions